**I opened the Hello World Zoom App from the Zoom plugin inside the Zoom client, but there's no Share App button and no user name. Those should show up anywhere in Zoom, shouldn't they?**

No. In this example from the partner-built Zoom plugin for Claude, they appear only when `runningContext`, the field returned by the Zoom Apps SDK's `sdk.config()`, is `'inMeeting'` or `'inWebinar'`.

```javascript
const context = configResponse.runningContext;

if (context === 'inMeeting' || context === 'inWebinar') {
  const meeting = await sdk.getMeetingContext();
  const user = await sdk.getUserContext();
}
```

In those two contexts, the page shows `meetingTopic` from `sdk.getMeetingContext()`, falling back to `meetingID`. It shows `screenName` and `role` from `sdk.getUserContext()`, and it adds a Share App button that calls `sdk.shareApp()`. In any other context, it displays "Open this app during a meeting for full features."